**I listed my memory versions on Bedrock and every `content` is null, yet the size says 28 bytes. Is my data gone?**

The likely cause is the default view. List Memory Versions, a beta endpoint of the Claude API on Amazon Bedrock, takes a `view` query parameter that controls whether `content` is included, and list operations default to `view=basic`. Anthropic's example call omits `view` and gets `content: null`, while `content_sha256` and `content_size_bytes` (28 in that example) are still filled in.

Request `view=full` to include the text, and expect at most 20 versions per page in that mode. Some versions stay empty under either view: when `operation` is `deleted` or the version is redacted, `content`, `content_sha256` and `content_size_bytes` are all `null`.